Reporting on a YouTube channel in Claude can mean listing the top videos by engagement, watch time or views. It can also mean daily figures such as subscribers gained and lost, shares, comments, likes, average view duration, watch time and views. In the Windsor.ai for YouTube & Video plugin, this reporting runs through Windsor.ai and is handled by video-insights.